Which request setting asks the Claude API for a readable summary of Claude's reasoning in a stream? It is a key nested in the `thinking` parameter of the Messages request, not a top-level argument. With the Anthropic Python SDK and `claude-opus-5-6`, the call opens as follows:

```python
with client.messages.stream(
    model="claude-opus-5-6",
    max_tokens=16000,
    thinking={"type": "adaptive", "display": "summarized"},
    messages=[{"role": "user", "content": prompt}],
) as stream:
    for event in stream:
        print(event.type)
```

The key is `display`, and the value that requests the summary is `"summarized"`. It sits beside `"type": "adaptive"` in this example. The thinking block remains optional, so some responses begin directly with text.